**How do I get files or a GitHub repo into my Managed Agents session? Also, can I hook up a memory store once it's already going?**

Pass the optional `resources` array when you create the session (`client.beta.sessions.create()` in the TypeScript SDK). It accepts files, GitHub repos and memory stores, and they are attached at startup to the container, the isolated compute instance where the agent's tools execute.

The answer to your second question is no. Memory stores can be attached only at session creation, and `resources.add()` cannot add one afterward. If the agent will need a memory store at any point in the session, list it in `resources` in the create call.